**VSDK_getRawAudio**

VSDK_getRawAudio is Zoom's official Video SDK sample for Windows that captures raw PCM audio. It demonstrates mixed audio, meaning all participants together, as well as per-user separation and the audio format. In the callback shown by the Zoom plugin for Claude's samples guide, the sample rate is 32000 Hz and the channel count is 1 or 2.

```cpp
void onMixedAudioRawDataReceived(AudioRawData* data) override {
    char* buffer = data->GetBuffer();
    int length = data->GetBufferLen();
    int sampleRate = data->GetSampleRate();  // 32000 Hz
    int channels = data->GetChannelNum();     // 1 or 2
    // Process PCM audio...
}
```